**PowerPoint generation works for me through Claude's Agent Skills. Do Excel, Word and PDF each need a different kind of API call?**

They share one Messages API request shape. Change `skill_id` and the prompt, and keep the code execution tool enabled. Among Anthropic's pre-built Skills, `"xlsx"` creates spreadsheets such as a quarterly sales tracker, `"docx"` writes Word documents such as a 2-page report, and `"pdf"` generates PDFs such as an invoice template. The spreadsheet case in the Python SDK:

```python
response = client.messages.create(
    model="claude-opus-5-6",
    max_tokens=16000,
    container={
        "skills": [{"type": "anthropic", "skill_id": "xlsx", "version": "latest"}]
    },
    messages=[
        {
            "role": "user",
            "content": "Create a quarterly sales tracking spreadsheet with sample data",
        }
    ],
    tools=[{"type": "code_execution_20260521", "name": "code_execution"}],
)
```

For the invoice, set `skill_id` to `"pdf"` and send "Generate a PDF invoice template".